# Claude Managed Agents: Questions and Answers

**What kind of product is it?**
Claude Managed Agents is Anthropic's suite of composable APIs for building cloud-hosted agents and deploying them at scale. It serves projects as small as a single-task runner and as large as a complex multi-agent pipeline.

**What does it supply?**
It pairs an agent harness managed by Anthropic, meaning the orchestration layer that runs the agent's loop, with production infrastructure. That infrastructure handles state, memory, permissions and scheduled execution.

**How is an agent's access to real systems controlled?**
Anthropic calls this feature trusted governance. Agents reach real systems with scoped permissions, and identity management and execution tracing are built in.

**Where can a developer see what an agent did?**
The Claude Console is the place to look. It directly includes session tracing, integration analytics and troubleshooting guidance, so each tool call, decision and failure mode is open to inspection.

**Is there an example of agents working with human teams?**
Asana is one. According to Anthropic, Asana built AI Teammates, which are collaborative AI agents that work alongside humans inside Asana projects, taking on tasks and drafting deliverables. Anthropic reports that the Asana team used Managed Agents to add advanced features dramatically faster than it would have been able to otherwise.

**Does Anthropic use the product itself?**
By its own statement it does: Anthropic's sales team runs its inbound on Managed Agents.